# How to Build a Live Session Dashboard for Claude Managed Agents

A dashboard for Claude Managed Agents typically needs a browsable list of sessions, live text from a running session, and notice of lifecycle changes. All three capabilities below have been available since June 30, 2026.

**Step 1: Page through sessions in both directions.** Call the list endpoint:

```
GET /v1/sessions
```

The response carries two cursors, which are values that mark a position in the list: `next_page` and `prev_page`. For a Back button, send the `prev_page` value as the `page` parameter of the following request, and the API returns the previous page.

**Step 2: Show text while the agent is writing.** Open the session's event stream:

```
GET /v1/sessions/{session_id}/events/stream
```

Event deltas, which preview a message's text as it is generated, are opt-in. Add the `event_deltas[]` query parameter to this request to receive them. The stream then delivers `event_start` and `event_delta` events ahead of the complete `agent.message` event. Render the preview from the first two event types, and replace it with the full message when `agent.message` arrives.

**Step 3: Receive lifecycle changes through webhooks.** Some things an operator cares about happen outside the session being watched. Webhooks for Claude Managed Agents cover the lifecycle of agents, deployments and deployment runs. The dashboard's backend can respond when a new agent version is published, when a deployment is paused, or when a scheduled run fails, with no polling loop. A failed scheduled run, for example, can raise a banner as soon as its webhook is received.